**Q: I'm thinking of moving all my passwords into Claude's saved logins and cancelling my password manager. Any reason not to?**

Keep your password manager. Saved logins, the beta feature rolling out gradually on Pro, Max, and Ultra plans in the US, exist so Claude can sign in to websites for you in its browser. They are meant for the particular sites you want Claude to use, and they don't replace a password manager.

The practical limit is that you can't get a password back out. Once it's saved, you can't view it and you can't export it. If you forget a password, Claude's saved logins won't show it to you, so keep your own record elsewhere.